Four conversations about the same web shop sit side by side in Leo's sidebar, and he can't tell from their names which one holds the checkout fix. He has started keeping a sticky note that matches each list position to a task.

Leo can drop the note, because sessions in the Code tab of Claude Desktop can be renamed. A session is one conversation with its own chat history, and the sidebar lists them so that several can run in parallel. To change a name, Leo opens the session and clicks the session title in the title bar, where he can call it "Checkout fix". He repeats that for the other three, opening each one and clicking its title.